**`thread.send()` with no messages resumes a reply**

`thread.send()` called with no messages resumes a stopped reply on a message thread, the beta server-side conversation object of the Anthropic TypeScript SDK. Three conditions apply: `resumption` is enabled, the `resumption-2026-10-08` beta is in use, and the reply has a resumption token. There is one exception. If the call that stopped there was `thread.toolRunner()`, which runs the tool loop over the thread, call `thread.toolRunner()` again instead.

```ts
const resumed = await thread.send(); // no messages
```